A freelancer who holds an email address on a client's company domain tries to connect one of the client's services from her personal Claude account, and the sign-in does not go through. The client's administrator wants to know whether an organization rule is involved.

The Compliance API reports such a rule as `connector_domain_guard_enabled`, returned by `GET /v1/compliance/organizations/{organization_id}/settings`. Admins know it as "Restrict verified-domain connectors to your enterprise". When it is true, only the enterprise's Claude accounts can connect a service by signing in to it with an email address on a verified domain. The restriction applies to supported connectors.

The setting describes the whole parent organization, so it is returned only to API keys that are not restricted to a single organization. It is also true only while the parent organization has a verified domain.